**Q: Where do the connector setup steps for Claude for Manufacturing actually live? I'm reading through the plugin and several skills seem to give the same instructions.**

The setup steps are kept in `known-systems.md`, a reference file belonging to the plugin's `custom-connector` skill. Its table has one row for each of the four supported connectors: Microsoft 365, Oracle NetSuite, Infor M3 and Autodesk Fusion.

The instructions match across skills by design. The file directs `onboarding`, `custom-connector`, `design-space-explore` and `rfq-to-quote` to quote the relevant row exactly, and the same rule covers any answer Claude gives to "which systems can you reach." Users who want to read the steps directly can also find the same text in the Claude for Manufacturing README.